# Design note: where a coding pipeline spends its extra budget

**Context.** Our pipeline on the Claude Platform attempts coding tasks and detects failures through tests. We considered three ways to raise the solve rate, using Anthropic's runs on its subset of the SWE-bench Pro software engineering benchmark. Effort here means the setting that trades cost for intelligence.

**Option A: more effort on every task.** Claude Opus 5.5 at `high` on all tasks solved 94.8% to 95.8% for $0.29 USD. Going to `xhigh` added about 1.4 points and multiplied the cost by 2.5, and that increase applies to every task.

**Option B: Claude Sonnet 5.5 with an advisor.** The advisor tool lets the working model consult a second model. In a 20-problem check with Claude Opus 5.5 as the advisor, Claude Sonnet 5.5 at its default `high` made no consultation at all. Supplying the system prompt that the advisor tool documentation suggests for coding tasks left the count at zero. Raising it to `xhigh` produced consultations on 4 problems with that prompt and 3 without, always on the attempts with the most turns.

**Option C: re-run only the failures.** With Claude Opus 5.5, a `low` first pass followed by `high` on whatever failed solved 96.4% to 97.5% for about $0.17 USD. Opening at `medium` instead gave 96.0% to 97.1% for about $0.24 USD. Opening at `high` and retrying its failures at `high` gave 96.9% for $0.31 USD.

**Decision.** We will trial Option C with `low` as the first pass. It was the cheapest re-run policy, and it beat a single `high` pass on both solve rate and cost. Option B stays on hold because the advisor went unused at the default effort of Claude Sonnet 5.5 in that check. Since the benchmark is public, the trial will use our own tasks.